A student building a robotics project wrote instructions for a Claude Code helper: first change into the `firmware` folder, then run the build as a separate step. The build keeps running from the wrong place.

The helper is a subagent, a specialized assistant with its own context window, and it handles directories in a particular way. It starts in the main conversation's current directory, provided that directory is inside the session's working directories. Within the subagent, `cd` commands don't persist between Bash or PowerShell tool calls, so the folder change from the first call is gone by the second.

The fix is to have the subagent change directory and build within a single tool call, or to spell out paths in each command. A subagent's `cd` also doesn't affect the main conversation's working directory, so the student's own session stays where it was.